**There's a `-cert-renew` CronJob in my MCP tunnel namespace. It runs every night, but the certificate never changes. Is it broken?**

Most likely it's behaving as designed. With programmatic access (Workload Identity Federation), Anthropic's Helm chart deploys this CronJob, named after the Helm `fullname` plus `-cert-renew`, to renew the server certificate automatically. It runs `setup renew-cert` daily at `serverCert.cronSchedule`, which defaults to `0 0 * * *` UTC.

A run does nothing unless the certificate is within `serverCert.renewBefore` of expiry, 30 days by default. Earlier runs are no-ops.

The automation doesn't replace oversight: monitoring expiry and confirming that renewal completes remain your responsibility. Installs without programmatic access get no CronJob at all. MCP tunnels on Claude Platform are in research preview.